Two numbers at the top of a saved shop map puzzle a process engineer: one seems to change over time and the other does not. In the floor layout contract of Anthropic's claude-for-manufacturing plugin, they count different things.

`Layout version` is an integer that starts at 1 and goes up by 1 on every save. A section with no version line is version 1. `Contract version` identifies the format, and it is 2.

```
- **Layout version:** 1
- **Contract version:** 2
```

When `Contract version` is absent, the section is read as version 1 with the contract's missing-behavior defaults. Under those defaults, machine rows with no `Read` column are `clear`, and rows with no `Status` column are `proposed`, so they draw no figures until they are confirmed again.